A genomics lab has a pair-programming assistant for its Python pipelines, built on `claude-opus-5-6` with prompt caching on. An hour into a session, the lab lead decides that all suggested code must be fully typed. The developer's fix was to rewrite the top-level `system` field, which made the next request miss the cache for the whole history.

The Claude Messages API offers mid-conversation system messages for this. The application adds an entry with `"role": "system"` to `messages`, right after the newest `user` turn:

```json
[
  { "role": "user", "content": "Now check the alignment step." },
  {
    "role": "system",
    "content": "From now on, every suggestion must include explicit type annotations."
  }
]
```

Nothing earlier is touched, so those turns remain byte-identical and the prefix cached by the previous request is still read from cache. The saving depends on caching being enabled through `cache_control` and on the conversation meeting the minimum cacheable prompt length.